One important app that can be fixed fast is the starting point recommended to security teams in a workshop held by Anthropic and its partner Tenex, which also explains why a team should begin there. Choosing which finding to handle first is treated alongside it, through the questions that settle that order. Both topics come under "Where to start" in the Cyber 101 virtual workshop, part of the title "Claude for Security Leaders: Cyber 101 Virtual Workshop with Tenex."